Marek is writing a small client library for a university's lecture archive and wants each method name to match the names Zoom uses for handling many recordings at once. The Zoom AI Services Scribe API has five batch job endpoints, and the Scribe API reference in the Zoom plugin for Claude lists an operation ID for each:

```
POST   /aiservices/scribe/jobs                 submitBatchAsr
GET    /aiservices/scribe/jobs                 listBatchJobs
GET    /aiservices/scribe/jobs/{jobId}         getBatchJobStatus
DELETE /aiservices/scribe/jobs/{jobId}         cancelBatchJob
GET    /aiservices/scribe/jobs/{jobId}/files   listBatchJobFiles
```

Two paths serve two operations each, and the HTTP method tells them apart. On `/aiservices/scribe/jobs`, `POST` submits a job and `GET` lists jobs. On `/aiservices/scribe/jobs/{jobId}`, `GET` returns the status and `DELETE` cancels the job. Marek names his five methods after these operation IDs and passes `jobId` in the path for the last three.